**Files Claude made that won't open after a move**

Kwame, a financial analyst, has dozens of spreadsheets and reports that Claude generated in his personal account's chats. A coworker who already moved to the company's Claude Enterprise organization warns him that her generated files came across but refuse to open.

The likely cause is an organization setting. If a Team or Enterprise organization has code execution and file creation turned off, files that Claude created in a migrating user's chats do move, but they can't be opened there.

The fix has to happen in advance. While still in his personal account, Kwame should download the files Claude created that he wants to keep, and then start the migration. After the move finishes, the personal account closes and he can't return to it for the downloads.